The fix path for corrections to Anthropic's Claude-based analytics agent is, in its data team's words, "deliberately boring." It has three steps: edit a markdown file, merge, and auto-sync everywhere. The team explained in June 2026 that it keeps the path this simple so a domain owner doesn't spend too much time on the task. The path is part of active correction harvesting, in which a scheduled agent drafts reference-doc fixes and opens PRs tagged to the domain owner.